The full handler for `client.Messages.New` in the Claude API Go SDK nests a status switch inside an `errors.As` test. API errors (non-2xx responses) enter the switch, and network failures fall to `else`.

```go
_, err := client.Messages.New(ctx, params)
if err != nil {
    var apierr *anthropic.Error
    if errors.As(err, &apierr) {
        switch apierr.StatusCode {
        case 404:
            // bad model ID / resource
        case 429:
            // back off and retry
        default:
            // other API error
        }
    } else {
        // transport-level error
    }
}
```

A 429 caused by a monthly spend cap is not retryable.